Tool use connects Claude to systems that already exist. In the Claude API, it acts as the bridge from a request phrased in natural language to the database, internal API or filesystem able to fulfill it. The developer specifies which operations are available and what their inputs and outputs look like, and Claude chooses which one to call based on the conversation. For a user-defined tool, the application runs the call against its system and reports back in a `tool_result` block.